"Why would I give an assistant access to my work apps at all?" asks Tomás, a finance director weighing whether to delay a supplier contract. The background to that decision is spread over spreadsheets, emails and upcoming meetings, and Claude knows none of it unless he supplies it.

Anthropic's answer is context. The Microsoft 365 connector for Claude, announced on October 16, 2025, lets Claude access a user's documents, communications and calendar. Anthropic says this gives Claude the context to collaborate more effectively, and it names three results: helping users reason through complex problems, make informed decisions and take action faster. These benefits are Anthropic's claims about the product. For Tomás, the practical route is to have his administrator enable the connector, authenticate with his own account, and then ask Claude about the contract.